`write:connector_requests` is the write scope of the Connectors API, which is in beta, and its name doesn't mirror the read scope `read:connectors`. On an Enterprise Admin API key it approves and denies connector requests, and it sets and removes blocks. `read:connectors` shows the Claude Enterprise organization's connectors, what each custom role allows on them, the connector requests that members have made, and blocks.